**Two frontmatter fields and one writing form**

Two fields, and only two, go in the YAML frontmatter of a skill's SKILL.md file: `name` for the skill name, and `description`. The instruction on anything further is "Do not include any other fields in YAML frontmatter." As for style, the writing always takes the imperative/infinitive form. Both rules come from the "Update SKILL.md" part of Step 4 in the skill-creator skill, which Anthropic publishes in the financial-analysis plugin of `anthropics/financial-services`.